A technical lead at a language-learning startup is reviewing retry code for a service that receives live lesson audio from Zoom. She wants to know how much time the service has to get back in after a socket drops.

The RTMS connection architecture guide in the partner-built Zoom plugin (anthropics/knowledge-work-plugins) lists a reconnection window for each Zoom RTMS WebSocket: 60 seconds for the signaling connection (control plane) and 65 seconds for the media connection (data plane). These windows matter because RTMS does not reconnect automatically, so her team's own code has to do it. The guide's example listens with `ws.on('close', ...)`, calls `reconnect()` after a delay, and doubles that delay to a 30-second cap with `retryDelay = Math.min(retryDelay * 2, 30000)`. She can check the retry schedule against 60 seconds for signaling and 65 for media.